The same Claude Fable 5.2 coding agent serves two teams at a weather-data company, with different results. One team's prompt calls the repository "the sensor group's code", and the agent adds a new parser that mostly repeats two existing ones. The other team's prompt tells the agent the repository belongs to it, and there it merges similar parsers and fixes a nearby bug unasked.

Ownership wording explains the gap, because Claude Fable 5.2 pays close attention to whose code it is working on. In Anthropic's testing on small coding tasks, a prompt that was silent on ownership or presented the code base as someone else's tended to produce additions to the existing structure, even duplicated ones. Told that the code base was its own, the model often consolidated duplicated code and sometimes made related fixes nobody requested. Each team should pick its wording by the behavior it wants.